**Cosine similarity**

Cosine similarity measures the cosine of the angle between two vectors. In a RAG (retrieval-augmented generation) pipeline with Claude, the vector database uses it to determine which stored chunk embeddings are most similar to the embedding of the user's query. The calculation uses the dot product formula:

```
cos(a) = (A · B) / (||A|| · ||B||)
```

A and B are the two vectors being compared, and a is the angle between them.